Exact clause text, a plain explanation of the risk, and a specific request to make of the vendor are the three things supplied for each flagged clause. The request appears under "Ask for," and three of the four flags also offer replacement wording; the auto-renewal flag lists options without any. This layout applies to red and yellow flags alike in `flagged-summary-saas.md`, the worked SaaS agreement example that accompanies the contract-review skill in Anthropic's Small Business plugin.